Setup repairs, for an MCP tunnel in Claude Enterprise, include two actions: running setup again and revoking an unused CA (certificate authority). Setup is carried out by `setup`, the setup component of the tunnel stack that an organization deploys. That component connects to `api.anthropic.com` over TCP port 443 on each run with a setup token, including a later CA replacement.